Before each request, a Portuguese tutoring app rewrites the early part of the lesson, cutting old dictionary lookups out of past messages to save room. The lessons also carry thinking blocks, the content blocks that hold Claude's reasoning from earlier assistant turns.

That rewriting is risky. A client-side change to an earlier turn can invalidate the thinking blocks in every assistant turn that comes after it. Context editing on the Claude API (beta, enabled with the header `context-management-2025-06-27`) does the trimming on the server instead. On models with preserved thinking, server-side context management never invalidates thinking blocks; that guarantee is stated for those models specifically.

The fix is to send the lesson unchanged and let the API clear old tool results. These are the extra arguments to `client.beta.messages.create(...)` in the Python SDK:

```python
betas=["context-management-2025-06-27"],
context_management={"edits": [{"type": "clear_tool_uses_20250919"}]},
```